**Q: Looking for something like a `dynamic_filtering: false` flag for Claude's web fetch tool. What's the switch called, and where does it go?**

The setting is `allowed_callers`. Give it the array `["direct"]` and put it on the `web_fetch` tool definition itself, inside the request's `tools` list. That turns off dynamic filtering, in which Claude writes and runs code to filter fetched content before it enters the context window. With the Python SDK and the Messages API:

```python
client = anthropic.Anthropic()

response = client.messages.create(
    model="claude-opus-5-6",
    max_tokens=4096,
    messages=[
        {"role": "user", "content": "Summarize https://example.com/article"}
    ],
    tools=[
        {
            "type": "web_fetch_20260318",
            "name": "web_fetch",
            "allowed_callers": ["direct"],
        }
    ],
)
print(response)
```

Keep the brackets, since the value is an array. The versions that use dynamic filtering are `web_fetch_20260209` and later.